Having inherited a ferry cargo loading helper that calls Claude Haiku 4.5 (`claude-haiku-4-5-20251001`), a developer wants it to reason through weight balance. She plans to copy the `adaptive` setting from a newer project.

That setting is the wrong fit. Claude Haiku 4.5 thinks only when the Messages API request sets `thinking`, and its sole mode is manual extended thinking, the legacy mechanism in which the request names a token target. In the Python SDK:

```python
response = client.messages.create(
    model="claude-haiku-4-5-20251001",
    max_tokens=16000,
    thinking={"type": "enabled", "budget_tokens": 8000},
    messages=[{"role": "user", "content": "Balance these 20 trucks across two decks."}],
)
```

Claude Opus 4.5 (`claude-opus-4-5-20251101`) and Claude Sonnet 4.5 follow the same rule: off by default, manual only. Availability limits both as alternatives. Claude Opus 4.5 is deprecated on Anthropic-operated platforms, and Claude Sonnet 4.5 is retired except on Amazon Bedrock (`bedrock-runtime`).